A PHP plugin that drafts blog posts with Claude shows "Something went wrong" for every failure, whether the site owner's API key is revoked or the request is too large. The Anthropic PHP SDK maps Claude API statuses to separate exceptions in the `Anthropic\Core\Exceptions` namespace, which lets the plugin give each case its own message.

For 4xx responses, catch `BadRequestException` (400), `AuthenticationException` (401), `PermissionDeniedException` (403), `NotFoundException` (404), `ConflictException` (409), `ContentTooLargeException` (413), `UnprocessableEntityException` (422) or `RateLimitException` (429). On the server side, `GatewayTimeoutException` is a 504, `OverloadedException` is a 529, and `InternalServerException` covers every 5xx, including 500, 504 and 529.

The revoked key surfaces as `AuthenticationException` and the oversized request as `ContentTooLargeException`. Since a class also catches its subclasses, list the 504 and 529 classes ahead of `InternalServerException`.